Omar asked Claude Code to run a set of tests and summarize them. No results came back. Claude's reply instead contained `UserPromptSubmit operation blocked by hook`, although Omar had typed nothing that his prompt filter should reject.

He had Code Mode on, the experimental Claude Code feature in which Claude writes JavaScript that makes tool calls and returns output for Claude to read. The message means that his `UserPromptSubmit` hook received the code's output as a prompt and blocked it. Sometimes Claude reports only the reason that the hook gave. In that case, Omar should ask Claude to quote the message it received.

On Claude Code v2.1.328 or later, `UserPromptSubmit` hooks don't receive code output. On an earlier version, Omar can update, first moving any output check to a `PostToolUse` hook, or change the hook so that it doesn't block when `source` in its input is `poll_event`.